**Getting your own plugin's hooks to run over SSH in Claude Desktop**

When Claude Desktop's copy of a plugin reaches an SSH host without its hooks, the host needs its own installation. Use the same plugin marketplace as on your computer, and do the install from a terminal on the remote machine, adding Claude Code beforehand if the `claude` command is missing. Confirm the result by opening a new session and seeing that the hook runs. Go to your administrator rather than installing remotely if the plugin is your organization's, if your organization depends on the hook for blocking actions, or if it limits hooks.